# Decision guide: whose approval does a contributed pull request need in Claude Approvals?

Claude Approvals reports, through the **Claude Approvals** check on GitHub, who still has to approve a pull request under the policy file `.claude/approvals.yml`. Work through these questions when the contribution comes from outside the team. "Maintainer" means someone with write access.

**1. Does the maintainer requirement apply?** Two conditions must both hold: Approvals is outside observe mode (in that mode the title starts **(observe mode)**), and a policy rule covers a file that the pull request changes.

**2. Where did the pull request come from?**

| Origin | What a pass needs when both conditions hold |
| :- | :- |
| A fork | Approval from a maintainer other than the opener |
| Opened by a person without write access | The same: approval from a maintainer other than the opener |

The opener's own approval can't meet this requirement in either row.

**3. Has a maintainer only vouched?** On a fork's pull request, commenting `@claude approvals rerun` with the latest commit's full SHA lets classifiers such as Code Review run for that commit. The approval in the table is still outstanding, because Approvals treats vouching and approving as separate acts.

**4. Does a rule use `"!pr/authors"`?** Such a rule has a seat, a place for an approval, that excludes authors. Choose a maintainer who isn't a known author, because that person can approve to fill the seat.

A maintainer who uses the `@claude approve` comment, which can count as an approval for the check, adds the commit's full SHA on a fork's pull request and makes the command the comment's only text.